After an overnight research job finishes, a product manager wants to see what the agent did step by step and how much it spent, without reading raw API output. A colleague tells him there is a web page for it.

That page is in the Console at platform.claude.com, under Managed Agents. It lists the Claude Managed Agents sessions, each one a running instance of an agent, and opens any of them in a session viewer. The viewer has a timeline minimap, a transcript grouped by model request, and an Inspector panel with five tabs: Session, Events, Tools, Resources and Threads. The Inspector includes cost and spend against a budget, which answers his second question.

Access depends on his role. The session viewer is for Developer and Admin roles only, so with any other role he would have to ask someone who holds one.